The Justworks Official MCP Server, a Claude marketplace listing for reaching Justworks HR data in Claude, offers five time-off tools. A tool here is a named operation that the server makes available to Claude. The time-off set is:

```
create_time_off_balances_report
get_time_off_balances_report_by_id
list_time_off_policies
list_time_off_requests
review_time_off_request_by_id
```

Two of the names refer to balances reports, one refers to policies, and two refer to requests.